Two developers disagree about a project description. One has been sending an AI individual requests, such as renaming a set of variables. The other wants to define what the AI knows about their codebase and how it should behave, then let it work alone. They keep calling both approaches "automating", which confuses their manager.

The lesson "Why do we need AI Fluency?" in Claude Academy's course "AI Fluency: Framework & Foundations" separates the two. Automation is the first developer's approach: the AI completes specific tasks based on instructions. Agency is the second's: the person configures the AI to work independently on their behalf, establishing its knowledge and behavior patterns rather than just giving it specific tasks. The difference lies in what the human supplies, which is task instructions for Automation and knowledge and behavior patterns for Agency.